Claude Opus 4.8 is an example of a plaintext advisor in Claude Managed Agents (beta): when the primary thread consults it for guidance, the client can read the advice as text on the event stream. `claude-opus-5-6` returns redacted results instead, so the client sees only `[{"type": "redacted"}]`. The choice isn't always open, because some agent models pair only with redacted-result advisors; the advisor tool's model compatibility table lists valid pairs. A model's policy can also change without an API change. Advisors are unavailable on Amazon Bedrock.